File isolation and network isolation let Claude Code work more safely and ask for permission less often. An open-source runtime on your own machine provides both. You can sandbox BashTool with auto-allow, sandbox BashTool with regular permissions, or choose no sandbox. The capability stays off until you opt in, and an organization's policy can disable it; a "not available" response likely means that your admin has not enabled it for the workspace. The command to opt in is `/sandbox`.